**When a longer prompt cache lifetime breaks gateway requests**

A Claude Code request fails when the model provider behind the Claude apps gateway rejects the cache lifetime it asks for. That risk is why the 1-hour TTL (time to live) needs a check first: every model served by the gateway must be offered with it upstream before an administrator opts in through a policy. Left alone, the CLI caches with the 5-minute TTL on these sessions. Standard prompt caching itself is available, since the gateway passes each upstream provider the request's `cache_control` breakpoints.